Leo writes release notes for an open-source library. His reusable Claude Code prompt has grown unwieldy, since the template, a sample of the finished format and the steps all sit in one file.

His setup uses the legacy `.claude/commands/` format, which was a single flat file, so everything had to live in the prompt itself. A Claude Code skill, a reusable workflow defined in `.claude/skills/`, is a directory rather than a single file. Alongside `SKILL.md`, it can hold templates Claude fills in, example outputs showing the expected format, or scripts Claude executes as part of the workflow. Leo can keep his instructions in `SKILL.md` and move the release-note template and the sample output into their own files in the same directory.